**How to read the 2026-10-08 single-agent-loop-kit results and compare a newer run with them**

These steps apply to the Tamberwick Home support desk example in Anthropic's `anthropics/single-agent-loop-kit` repository, whose `example-run/` folder keeps the logs of a run made on 2026-10-08.

1. **Print the recorded comparison.** From `examples/support-desk`, run the command below. It compares `baseline`, the system as it started, with `v1`, the system after the returns subagent was folded into the main agent.

```bash
python3 ../../skill/scripts/compare.py example-run/results baseline v1
```

2. **Match the task sets.** The recorded run was scored on twelve tasks, t01 to t12, which was the whole eval at the time. Today's eval has nineteen. The seven later tasks, t13 to t19, carry the tag `break-check` and were not part of the recorded run. To set a newer run beside the old one on the same twelve tasks, add `--skip-tag break-check` to `compare.py`.

3. **Expect differences in the tooling.** The run used the kit as it stood on 2026-10-08. The runner now also writes a `run.json` beside the results, and `compare.py` prints more than it did.

4. **Treat the saved diff as partly out of date.** The app part of `fold-returns.diff` still applies to the current example. Its test hunk does not, because `tests/test_kit.py` has moved on.

5. **Choose enough reps.** The recorded run used two reps per variant, which its README calls thin: one flip moves a task by half. Use three or more when a decision rests on a single task.